Saving an endpoint URL doesn't start any traffic to your AI security server. In Inference hooks for Claude Enterprise, checks begin only when **Enforce verdicts** is on. If you change nothing else first, prompts and tool calls are what get sent, because **Check prompts and tool calls** and **Validate tool calls** start on and the beta **Check files** and **Send file content** switches start off. Prompt verdicts then have 5,000ms, and an unreachable server lets requests proceed, since **Mode** starts at **Allow the request**.